Two developers run the same version of Claude Code, yet one is missing features that the other has. The first works inside a shared container image whose environment variables she has never read through. Her plan is to compare both machines' environments line by line.

The `/status` command is the quicker check. Claude Code 2.1.326 (November 16, 2026) added a row to `/status` that says when the provider, or an environment variable such as `DISABLE_TELEMETRY`, turns features off.

She types `/status` in her session and looks for that row. If an environment variable is responsible, she knows to look for it in the container image. If her provider is responsible, the difference lies in which provider each developer uses. The row needs version 2.1.326 or later, which `claude --version` confirms.